**If Claude Code warns that my allow rule has a wildcard before the rest of the command, it has disabled the rule, hasn't it? So I'm safe to ignore it?**

It hasn't disabled anything. Claude Code keeps the `Bash` allow rule and matches it exactly as before, so a rule such as `Bash(git -C * status *)` goes on approving any options inserted at the first `*` without asking you. The warning is there to tell you that the wildcard may be broader than you intended and to give you the chance to narrow it.

The broad rule stays in force until you edit it yourself. Rewriting it as `Bash(git status *)`, with the wildcard after the subcommand, is one way to narrow it.